**Picking up yesterday's files with a follow-up message**

An agent clones code and writes a report during one turn, and the user sends another message the next morning, after the sandbox pod has gone. In self-hosted Claude Managed Agents running on Kubernetes, the report is still there, provided nothing has freed the session's storage in the meantime. Files outlive the pod because they are kept on a volume that belongs to the session. That volume backs `/workspace`, and the chart gives it 10 GiB by default.